**Stepped down from org admin to developer and most workspaces vanished**

*Last week I could open everything in our Claude Platform organization. Now I see only one workspace. Is this a bug?*

It's expected. When an organization admin or billing member is demoted to user or developer, they lose access to all workspaces except those where they were manually assigned a role. Your broad access came with the admin role and left with it. As a developer, you need to be manually added to each further workspace you work in.

The reverse also holds: a user promoted to the organization admin or billing role gains automatic access to all workspaces.